Box, an Intelligent Content Management platform, records several measures on the same evaluation run: tokens, cost, time to finish and tools called. It also measures consistency across repeated runs, since customers tend to run the same task across every contract or invoice. Yashodha Bhavnani, VP of AI Products at Box, said, "One run tells you what a model can do, repeated runs tell you what it will do."